**Test Enforcement hook pattern**

Test Enforcement, from the hook patterns reference in Anthropic's plugin-dev plugin for Claude Code, is a prompt-based hook on the Stop event with matcher "*". Its prompt says to review the transcript and, if code was modified with the Write or Edit tools, to verify that tests were executed. When no tests were run, it says to block with the reason 'Tests must be run after code changes'. The stated uses are enforcing quality standards and preventing incomplete work.

```json
{
  "Stop": [
    {
      "matcher": "*",
      "hooks": [
        {
          "type": "prompt",
          "prompt": "Review transcript. If code was modified (Write/Edit tools used), verify tests were executed. If no tests were run, block with reason 'Tests must be run after code changes'."
        }
      ]
    }
  ]
}
```